**Removing a model or limiting effort for every member at once**

An organization on Claude Enterprise may want a model gone for all members, or want a maximum on effort (the amount of work a model puts into a response, which costs more tokens as it rises) that no custom role can exceed. It can switch the model off for everyone, unless it is a Haiku model, because those always stay available. It can also set the maximum per model, binding every member. These controls are the organization-wide model on/off setting and the organization-wide effort cap.